An urban-planning game developer, Oskar, asks a server to build a city simulation and wants to attach a marker for tracking that job's progress. He has been tucking it in beside the city name, mixed with the tool's own inputs.

In the Model Context Protocol (MCP), version 2026-07-28, the progress token of a `tools/call` request goes in `params._meta` under the key `progressToken`, not inside `arguments`. It sits next to the protocol version, client info and client capabilities keys. These are the request's `params`:

```json
{
  "_meta": {
    "io.modelcontextprotocol/protocolVersion": "2026-07-28",
    "io.modelcontextprotocol/clientInfo": {
      "name": "ExampleClient",
      "version": "1.0.0"
    },
    "io.modelcontextprotocol/clientCapabilities": {},
    "progressToken": "oivaizmir"
  },
  "name": "build_simulation",
  "arguments": {
    "city": "Micropolis"
  }
}
```

Oskar moves his token into `_meta` and leaves `arguments` for what the `build_simulation` tool itself takes, here `city`. Unlike its three neighbors, the `progressToken` key has no `io.modelcontextprotocol/` prefix.